`resources` and `vault_ids` are optional attachments that a Claude Managed Agents (beta) session can receive through `client.beta.sessions.create` in the TypeScript SDK. `resources` mounts files uploaded earlier. `vault_ids` attaches vaults that hold credentials for MCP (Model Context Protocol) servers. Each call below also passes `agent`, `environment_id` and `async_tools`, using an agent and an environment that already exist.

```typescript
const withFile = await client.beta.sessions.create({
  agent: { type: "agent", id: agent.id, version: agent.version },
  environment_id: environment.id,
  async_tools: { type: "enabled" },
  resources: [{ type: "file", file_id: file.id, mount_path: "/data.csv" }],
});

const withVault = await client.beta.sessions.create({
  agent: agent.id,
  environment_id: environment.id,
  async_tools: { type: "enabled" },
  vault_ids: [vault.id],
});
```